**What does Tsukumo Labs actually build with Claude?**

Tsukumo Labs Inc. starts from desktop traces, which are records of activity on a desktop computer, collected on an opt-in basis. It turns those traces into specifications, or specs, that are reviewed and then run as agents powered by Claude. The order is observation first, a reviewed spec second and a Claude-powered agent last. This account comes from the description of the company's Code with Claude session, "The last mile is the spec", which also says that the company had spent six months on enterprise AI work in Japan.